`safe.directory` is the git setting to add when checkout directories on a Claude Code self-hosted runner are owned by a different uid than the runner process. Without it, git refuses to operate on those directories. Add it system-wide in the runner image's Dockerfile:

```dockerfile
RUN git config --system --add safe.directory '*'
```

Self-hosted environments, which run cloud sessions on runners inside your network, are in public beta on Team and Enterprise plans.